A wine-list app looks up current vintages for 25,000 bottles by having Claude search the web, one request per bottle, all submitted as a single background job. The engineer fears that so many parallel lookups will burn through the company's search allowance, and she has sketched a scheduler that drips requests out by hand.

The Message Batches API, which processes Messages requests asynchronously, already has a brake for this. Its batch worker throttles calls to the `web_search` server tool for each organization. The purpose is to keep highly concurrent batch processing from exhausting the organization's web-search rate limit.

The trade-off is time. Most batches finish in less than 1 hour, but a very large batch built around web search might take longer to complete. She can submit the bottles as a batch and should leave slack between submission and the moment the updated wine list is due.